**Q: Our vendor hosts its own MCP server. Do I paste the API keys into the chat so Claude for Manufacturing can write the integration code?**

No on both counts. An existing vendor MCP (Model Context Protocol) server is Tier 1 of the custom-connector skill's access ladder, where Claude is told to output system-specific setup instructions, never code. The instructions cover:

- Exactly where in the vendor's admin console to generate credentials
- What scope to request, which is read-only unless a write is genuinely needed
- Whether your plan tier includes the MCP, and what to do if it doesn't
- Where to enter the credentials, with an explicit instruction not to paste them into the chat
- A test call that proves it works by showing real records back